Marek is writing a small wrapper function so his colleagues can look up their company's Claude groups from an internal tool. Before he settles the function signature, he needs to know which arguments a caller can pass, and whether any are mandatory.

His wrapper targets the Claude API's List Compliance Groups endpoint, `GET /v1/compliance/groups`. It accepts three query parameters, and all three are optional:

- `limit`: the maximum number of results, from 1 to 1000, with 500 as the default.
- `name_prefix`: a string that filters groups by the start of their name, empty by default.
- `page`: an opaque token copied from a previous response's `next_page` field.

Marek can give his function three optional arguments and send only the ones the caller supplies.

```bash
curl "https://api.anthropic.com/v1/compliance/groups?limit=50&name_prefix=Engineering" \
    -H 'anthropic-version: 2026-10-21' \
    -H "Authorization: Bearer $ANTHROPIC_COMPLIANCE_API_KEY"
```